Two partners run a catering business. One wants a quick answer in the conversation, while the other wants a spreadsheet to check line by line, and they wonder whether they must choose.

They do not, because the cash-flow-snapshot skill in Anthropic's small-business plugin always delivers three outputs from a run. The first is a chat summary of the 30/60/90-day cash flow forecast. The second is a downloadable XLSX workbook with Summary, Detail and Risks sheets. The third is a forecast page, delivered in the form set by the owner's stored output preference. The skill marks all three as "always," and it states that the forecast page goes alongside the chat summary, never instead of it. The partner reading in chat still gets the summary when the page and the workbook are produced.